**Imported vault credential looks half empty**

*Used `-generate-config-out=generated.tf` on a vault credential with the Anthropic Terraform provider. No secret anywhere, and `token_endpoint` is `null`. Did the import break?*

It worked as designed, and there are two separate gaps to fill in `generated.tf`.

The secret is absent because secrets can't be imported. Supply it through the credential's write-only arguments, whose names end in `_wo`.

The URL arguments, `mcp_server_url` and `token_endpoint`, are `null` for another reason: URLs are sensitive, so the generated configuration leaves them out. Enter the real values by hand.

After both edits, run `terraform plan` to check the result, and then `terraform apply` to finish importing the credential.